After an evening of failing to get a third-party server working with his desktop assistant, Dev found an invite to the Model Context Protocol (MCP) chat server and figured it was a help desk. He drafted a message asking someone to walk him through his setup.

The MCP Discord server is the wrong place for that request. According to SEP-994, the community's communication guidelines proposal created on 2025-07-17, the server is designed for MCP contributors and is not intended for general MCP support. Its role is real-time or ad-hoc discussion among the people working on the project. If Dev later decides to contribute, the server becomes relevant to him, since its public channels include community onboarding and contribution guidance.